**Troubleshooting a browser toolset driver (Anthropic Python SDK, `browser_toolset_20260801`, beta)**

A driver is your subclass of `BetaAbstractBrowserToolset20260801`, and `_browser_state(context)` is its required report on the browser.

**The run stops after a browser call.** Look for an exception raised inside `_browser_state`. The SDK calls it after every call, including failed and refused ones, and an exception from it ends the run. Catch failures within the method and return a `BetaBrowserState` listing all open tabs and the drained `state_changes`: opened tabs, downloads, and a `BetaDialogDismissed(kind=..., message=...)` for each native dialog you dismissed.

**`new_tab` fails although the tab opened.** After `new_tab`, the new tab has to be the only one marked `active`. Any other report fails the call.

**`confirm` shows the wrong page.** Your `confirm` callback, which approves calls, gets the tab URL from the driver's last report and not from the live browser. Mark exactly one tab `active`, mark it truthfully, and honor `tab_id` wherever a member accepts it.

**The model ignores what `list_tabs` returned.** Return values of `new_tab`, `switch_tab` and `list_tabs` are not shown to the model, which reads the `browser_state` block. Fix the state report.

**Page text is enormous.** The SDK sends the output of reading members such as `get_page_text` uncut, so the driver has to bound it. An action such as a click should return one line of text at most.

**Clicks land in the wrong place.** Coordinates are viewport pixels in the frame of a full-viewport screenshot. Capture the viewport instead of the full page, at device scale factor 1, or scale the coordinates in the driver.

**The API rejects a screenshot.** The SDK never resizes images, and the API refuses one that is over the model's image limits.